**Questions and Answers on Getting Firefox Control Running**

*Is the Firefox Control extension enough on its own?*

No. Firefox Control, the Claude marketplace plugin for controlling Mozilla Firefox, requires a separate component that is installed in Firefox as an add-on.

*Where is that add-on found?*

It is published at https://addons.mozilla.org/en-US/firefox/addon/browser-control-mcp/.

*Which piece should be installed first?*

The Firefox add-on comes first. Its settings page then opens automatically.

*What is done on that settings page?*

The user copies the secret key shown there. The key is then pasted into the configuration of the Firefox Control extension.

*Which tools does Firefox Control offer?*

There are eight: `open-browser-tab`, `close-browser-tabs`, `get-list-of-open-tabs`, `get-recent-browser-history`, `get-tab-web-content`, `reorder-browser-tabs`, `group-browser-tabs` and `find-highlight-in-browser-tab`.

*What would a first session look like?*

Suppose a user wants an assistant to tidy a crowded Firefox window. The user installs the add-on, copies the secret key from the settings page that opens, and pastes it into the extension's configuration. Judging by their names, the tools that fit the request are `get-list-of-open-tabs` for seeing what is open, `group-browser-tabs` and `reorder-browser-tabs` for arranging tabs, and `close-browser-tabs` for removing the unwanted ones. If the user also asks what a page says, `get-tab-web-content` is the matching tool, and access to webpage content first requires the user's explicit consent for that domain through browser-side permissions.